**Branching on a safety decline in a bash script that calls Claude Fable 5.2**

Suppose a shell script treats every HTTP 200 from the Claude Messages API as a usable answer. With Claude Fable 5.2 (`claude-fable-5-2`) that assumption fails, because requests turned away by the safety classifiers also come back as 200. Only the body shows the difference, so the script should parse it with `jq` and test for the value `"refusal"` in `stop_reason`.

```bash
# $response is the captured JSON body
if [ "$(echo "$response" | jq -r '.stop_reason')" = "refusal" ]; then
  echo "request declined"
fi
```